**Q: My custom skill called `computer-use` stopped loading in Claude Code on my Mac. I'm guessing the name is now taken?**

That guess is right. Claude Code 2.1.332 made `computer-use` a reserved skill name on Macs that have computer use turned on. On such a machine, your own skill or command with that name stops loading, and a start-up notice says to rename it. Give the skill a different name, as the notice says. The reservation has two conditions: the machine is a Mac, and computer use is on.